Road appraisal takes weeks and runs to tens of thousands of dollars, according to a Code with Claude session description on claude.com. Against that baseline, the description reports a tool that goes from dashcam footage to a complete economic appraisal in 5 minutes for $6. A Kampala transport engineer built that tool with Claude Code, and its name is TARA.